**Finding monthly API credits for a Max, Ultra, or Team plan**

A Claude Max, Ultra, or Team subscriber trying to find their monthly API credits should look in the Claude Console. Every credit is gathered in one place within the Console organization that is linked to their plan, so the monthly API credits are listed there along with any other credits. After opening that linked organization, the place to go is Settings > Billing.